`claude-code-releases` is the path on `downloads.claude.ai` from which an administrator downloads Claude Code to preinstall on Linux hosts for Claude Desktop SSH remote sessions. Three files come from it: `manifest.json`, its signature `manifest.json.sig`, and the program `claude`. Set `CODE` to the `Bundled Claude Code version` from the Claude Desktop release notes and `CODE_BUILD` to the host's build, such as `linux-x64`.

```bash
CODE="<Claude Code version>"
CODE_BUILD=linux-x64
curl -fsSLO "https://downloads.claude.ai/claude-code-releases/$CODE/manifest.json"
curl -fsSLO "https://downloads.claude.ai/claude-code-releases/$CODE/manifest.json.sig"
curl -fsSL -o claude "https://downloads.claude.ai/claude-code-releases/$CODE/$CODE_BUILD/claude"
```